Forty-four tools, none of which writes: that is how one Claude marketplace listing describes its connector, saying that it "never writes to your account on behalf of an AI client." Every one of the tools is read-only by that account. The connector in question belongs to Find Your Great, a product that turns a person's work into a record of what they accomplished.